The Claude Enterprise Analytics API gained the ability to report token usage and cost in US dollars (USD), as Anthropic announced on May 7, 2026. The addition consists of four new endpoints, which were released in public beta. They are meant for admins of Claude Enterprise organizations on consumption plans, who can pull both token counts and USD cost through them.